The Anthropic PHP SDK is Anthropic's library for calling the Claude API from PHP code. It works in any application that runs PHP 8.1.0 or higher. Installation is one Composer command, which adds the SDK package, `anthropic-ai/sdk`, together with version 7 of the Guzzle HTTP client:

```bash
composer require "anthropic-ai/sdk" "guzzlehttp/guzzle:^7"
```

Guzzle appears in the command because it is the recommended HTTP client for the SDK.